**Missing 'plugin:' prefix and a row called 'Unknown skill'**

*Two oddities in my skill usage export: plugin skills have lost their 'plugin:' prefix, and one row is labelled 'Unknown skill'. Bugs?*

Both are intended behavior of `skill_display_name`, the human-readable name field in Get Skill Usage (`GET /v1/organizations/analytics/skills`). Skills that come from plugins are shown there without the 'plugin:' prefix, so code that looks for that prefix in the display name will find nothing to match. The other row is the literal 'unknown' bucket, which receives the fixed label 'Unknown skill' as its display name. This endpoint is open to organizations on a Claude Enterprise plan and requires an API key with the `read:analytics` scope.